Zoom's classic OAuth scope `report:read:admin` ("View report data") extends to webinars as well as meetings. The Zoom plugin's scopes reference in anthropics/knowledge-work-plugins associates five webinar report APIs with it: Get webinar detail reports, Get webinar participant reports, Get webinar poll reports, Get webinar Q&A report and Get webinar survey report. All five are Get operations that retrieve report data.